Fantasy-football players read Claude's matchup commentary as it streams in through the site's own wrapper service, which passes along text and a bare "done" signal. The developer writing an eval considers bypassing the wrapper and calling the Claude API from a separate script, since the wrapper reveals nothing about token counts.

Measuring through the real entry point is preferred whenever possible, and here that is the wrapper. When a streaming proxy or wrapper doesn't surface `model`, `usage` or `stop_reason`, the fix is a small additive change to its final event: keep what the event already sends and add those three fields. The eval runner, the script that pushes each test case through the app, can then record them per case. Lacking those fields, the eval report can't derive cost or flag truncated replies.